Carvana's wholesale platform team tested Claude Tag for two weeks in its intake and alert channels. Claude Tag had read-only access to the resources an on-call engineer would typically consult, including work tickets, build history, and code. According to Anthropic's case study, across five cases it traced the initial report to its underlying cause and identified the relevant code rather than restating the symptom. Each case ended with a ticket filed, a pull request offered, or a fix deliberately not made.